Each morning a DevOps lead finds red marks on her project's GitHub Actions runs and spends time sorting out which ones are broken code and which were simply blocked by security rules. Her dashboard shows that something failed but not what it means.

The Claude Cookbook's Observability Agent notebook (September 12, 2025) addresses this kind of work. Built with the `claude_agent_sdk` Python package and connected to Model Context Protocol (MCP) servers, its agent is described as an autonomous observability system. It watches GitHub Actions workflows, tells real failures apart from security restrictions, and analyzes test failures in detail, shifting a DevOps workflow from passive monitoring to intelligent incident response. The notebook's example prompt asks for current status, failing jobs and their severity, and prioritized actions, and ends with "Do not create issues or PRs - this is a read-only analysis." She can adapt that prompt to her own repository.